**Q: So in Claude for Manufacturing I get exactly one look at the rates I entered before they're saved?**

That's right. The `onboarding` skill tells Claude to show commercial rates back once, in the approval draft's own section headed "Commercial rates — internal, check these before you say yes." The purpose of that single showing is to let you catch a typo. The values appear nowhere else in the conversation. Nothing is written until you say yes, and after the write Claude is to confirm the rates by name rather than by value.